The first-party Claude API is global by default. Its data residency options and their pricing are its own, and they are distinct from the regional and multi-region endpoints found on Amazon Bedrock and Claude Models on Google Cloud (Google managed). On the Claude API, geography is expressed through the `inference_geo` parameter: for Claude 4.6 and later models, specifying US-only inference with `inference_geo: "us"` incurs a 1.1x multiplier on all token pricing categories.